**My Claude app has no web search and no tools, so half the performance columns in the eval viewer are useless to me. Can I swap in my own?**

Yes. For `/claude-api build-eval` results, the full viewer's default perf columns come from side-channel keys that it reads by exact name from each `results.jsonl` row: `latency_s`, `tool_calls`, `web_searches`, and `usage`, which contains `input_tokens`, `output_tokens`, `cache_read_input_tokens` and `cache_creation_input_tokens`.

When the runner didn't track some of these, or your flow has different per-case fields that matter, add a `perf_fields` list to `.claude/hillclimb/<flow>/_state.json`. The table then shows what you measured instead of zeros. For the defaults that you keep, the spelling must match exactly.